**Q: I'm building an iPhone app that talks to Claude. Which auth method fits, and what can the app call with it?**

App Attest is the Claude API authentication method for iOS and macOS apps, available to accounts and organizations in the Claude Console. With it, the app calls Claude directly from the device.

Plan around its reach: App Attest covers Messages and token counting, within one workspace of your organization. So the app can send messages to Claude and count tokens using this credential.

The app works with a short-lived access token, which means you have no key to create or copy into the project. You register the app as part of setting App Attest up. The same method applies if you later ship a macOS version.